Two engineers in #mobile-release open the same settings page from a Claude reply. Amir can pick a model and add repositories there, while Jen finds nothing of the kind and suspects a browser problem.

Nothing is broken. In Claude Tag on the Enterprise plan, Amir is a channel manager for #mobile-release, meaning someone delegated to set up Claude in that channel without the Owner role. On the Configure page of a channel assigned to him, he sees the **Default model** card on the **General** tab, and the repository and access bundle cards on the **Tools and access** tab. Members without the role, like Jen, don't see those cards.

If Jen should have them too, an Owner can add her as a manager for that channel, as can a Claude Tag admin whose role also sets **Identity & Access** to **Can manage**.